**Releasing a held GitHub Actions run when working with Claude Tag**

If a workflow run is paused until someone approves it, or a deployment is pending, open the repository on github.com, go to its **Actions** tab, and approve it there yourself. Handing this step to Claude in a Claude Tag channel ends in a `403` refusal. GitHub placed that hold as a checkpoint for a human, and the Claude GitHub App, the identity Claude acts under in channels, isn't able to approve held runs or their pending deployments.